Kwame is designing a database table that records every agent session his support team closes out. He needs column names before the first row arrives and has been guessing at them.

The response of Archive Session, the Claude Managed Agents beta endpoint at `POST /v1/sessions/{session_id}/archive`, gives him the layout. Its example session object has these top-level fields: `id`, `agent`, `archived_at`, `async_tools`, `budget`, `created_at`, `environment_id`, `metadata`, `outcome_evaluations`, `resources`, `stats`, `status`, `title`, `type`, `updated_at`, `usage`, `vault_ids` and `deployment_id`.

Three kinds of identifier carry recognizable prefixes in the example. The session's `id` starts with `sesn_`, `environment_id` starts with `env_`, and the entry in `vault_ids` starts with `vlt_`. Kwame should allow empty values in some columns, because the example shows `archived_at` and `budget` as `null`.